Olu runs the observability stack at a digital health company and wants Claude activity to show up in the dashboards his team already uses. The company's HIPAA-ready Claude Enterprise organization has the HIPAA configuration applied to Claude Code (local mode) and Claude Cowork (local mode).

OpenTelemetry export is the feature that sends events to an organization's own monitoring tools, and it remains available under the HIPAA configuration. Two points matter before he connects it. First, Anthropic's Business Associate Agreement (BAA) does not cover the export, and whatever data leaves this way is the organization's responsibility. Second, Cowork events include session content by default. That content can be left out, so Olu should decide whether it belongs in his monitoring tools before he starts exporting.